**`InputRequiredResult` in the MCP ephemeral workflow**

`InputRequiredResult` is the incomplete response defined by Model Context Protocol proposal SEP-2322 (created 2026-02-03, Final). In the ephemeral workflow, for tools that accumulate no server-side state, a server MAY answer any client-initiated request with it. The result MAY include `inputRequests` (requests for input, such as an elicitation) and MAY include `requestState` (an opaque string the client echoes back). This one includes both:

```json
{
  "jsonrpc": "2.0",
  "id": 2,
  "result": {
    "resultType": "input_required",
    "inputRequests": {
      "duplicate_of": {
        "method": "elicitation/create",
        "params": {
          "message": "Since this is a duplicate, which work item is the original?",
          "requestedSchema": {
            "type": "object",
            "properties": {
              "duplicateOfId": {
                "type": "number",
                "description": "Work item ID of the original bug"
              }
            },
            "required": ["duplicateOfId"]
          }
        }
      }
    },
    "requestState": "eyJyZXNvbHV0aW9uIjoiRHVwbGljYXRlIn0..."
  }
}
```